# Questions and answers: sources, accuracy and support for Claude's web search

These answers apply to web search in the Claude apps, which lets supported models such as Fable 5.1, Opus 4.8 and Sonnet 5 draw on the live web and cite what they find. On Team and Enterprise plans, an Owner or Primary Owner enables it for the workspace before members can use it.

**Can one answer cover more than one source?**
Yes. You can ask for multiple sources, and Claude on these models is able to collect information from various places and synthesize it, giving you a comprehensive view.

**Does a cited answer still need checking?**
Important information does. Accuracy is Claude's aim, yet verification remains worthwhile. Every response that uses web search includes citations, and reading those cited sources against one another helps you understand the full picture.

**What about a decision with serious consequences?**
Base critical decisions on authoritative sources.

**Where do I take a question about web search?**
The Claude Help Center's Online Safety Contacts page is the destination for web search questions and support. Its address is https://support.claude.com/en/articles/11174660-online-safety-contacts.

**Is that also the place to ask for content to be taken down?**
Content removal requests have a page of their own, "Report, block, and remove content from Claude", at https://support.claude.com/en/articles/10684638. The two routes divide by purpose: Online Safety Contacts is for questions and support, while the "Report, block, and remove content from Claude" page is for removal.